Both `--profile <name>` and an inline `ANTHROPIC_PROFILE=<name>` pick a named profile, meaning a saved Claude API login, for one command of `ant`, the Anthropic CLI:

```sh
ant --profile <name> models list
ANTHROPIC_PROFILE=<name> ant models list
```

They differ when a key is exported. From `ant` 2.17.0, a profile passed with `--profile` wins over `ANTHROPIC_API_KEY` and `ANTHROPIC_AUTH_TOKEN`, while a profile named through `ANTHROPIC_PROFILE` is still overridden by either variable.